A school-timetabling tool lets `claude-opus-4-8` build the schedules while `claude-sonnet-5-5` suggests how to resolve room clashes. Before term starts, the developer considers swapping the builder for `claude-sonnet-5-6` and leaving everything else alone.

The tool relies on the Claude API advisor tool (beta). There the request's `model` is the executor, and the `model` in the tool definition is the advisor. The current setup is allowed, since `claude-sonnet-5-5` advises `claude-haiku-4-5`, `claude-sonnet-4-6`, `claude-sonnet-5`, `claude-haiku-5-5`, `claude-opus-4-6`, `claude-opus-4-7`, `claude-opus-4-8` and `claude-sonnet-5-5` itself.

The planned swap would break it with `400 invalid_request_error`. `claude-sonnet-5-5` cannot advise `claude-sonnet-5-6`, `claude-opus-5-6`, `claude-opus-5-5`, `claude-opus-5` or the Fable and Mythos executors. Moving the builder means moving the advisor too, and a `claude-sonnet-5-6` executor accepts itself:

```json
{
  "type": "advisor_20260301",
  "name": "advisor",
  "model": "claude-sonnet-5-6"
}
```